An access token printed by `gcloud auth application-default print-access-token` authorizes a Claude model lookup on Google Cloud (Anthropic managed). The project and workspace ID are placed in the URL path, along with the model identifier or alias in `$MODEL_ID`:

```bash
curl https://claude.googleapis.com/v1/projects/$ANTHROPIC_GOOGLE_CLOUD_PROJECT/locations/global/workspaces/$ANTHROPIC_GOOGLE_CLOUD_WORKSPACE_ID/invoke/v1/models/$MODEL_ID \
    -H 'anthropic-version: 2026-10-21' \
    -H "Authorization: Bearer $(gcloud auth application-default print-access-token)"
```

This curl request is how the beta Get a Model endpoint is called on that platform.